The Azure Instance Metadata Service (IMDS) returns managed identity tokens on Azure VMs and VM Scale Sets, including the Microsoft Entra token exchanged for Claude API access. Send a GET to `http://169.254.169.254/metadata/identity/oauth2/token` with `Metadata: true`, `api-version=2018-02-01` and `resource=api://<APP_ID>` (the audience app registration's identifier URI). If the resource has several user-assigned identities, add `client_id=<IDENTITY_CLIENT_ID>` to pick one. In Python:

```python
import requests

response = requests.get(
    "http://169.254.169.254/metadata/identity/oauth2/token",
    headers={"Metadata": "true"},
    params={"api-version": "2018-02-01", "resource": "api://<APP_ID>"},
    timeout=5,
)
response.raise_for_status()
token = response.json()["access_token"]
```